**I've got a Claude Code session that's grown into a whole stream of work. Where's the option to turn it into a project?**

Look in the session's sidebar menu, or in its **Move** submenu, for **Continue in project** or **Move to project**. Either one brings the session's work into Projects, the public beta feature where Claude coordinates related tasks from one ongoing conversation and starts a thread for each.

What you see depends on your plan. Team and Enterprise plans don't show **Continue in project**. On Team, use **Move to project** for a cloud session instead. On Enterprise, bring the work over yourself: create or open a project, then describe the work, or push the branch, add its repository, and give Claude the branch name.